**Q: Building a dropdown where users choose a Claude model, and I'd like each entry to show its limits. Must I type those in by hand?**

No. Claude Platform has a Models API, which is how code looks up a model's limits and capabilities. Your backend can ask it what a model such as Claude Opus 5.6 (`claude-opus-5-6`) supports and fill the dropdown from the answer, instead of relying on values someone copied over. The list endpoint is documented at https://platform.claude.com/docs/en/api/models/list, so read that before wiring up the UI. As a sanity check on what you display, Claude Opus 5.6 has a context window of 1M tokens and a maximum output of 128K tokens on the synchronous Messages API.